The `data-consolidate` skill in the Claude for Manufacturing plugin builds its consolidated dataset around six join keys, meaning identifiers that should be common across a plant's systems. As listed in its `join-keys.md` reference, they are the part number, the production work order number, the sales order number, the lot / batch number, the asset ID, and the supplier ID / vendor number. Everything the dataset is built around hangs off one of these six.